`CLAUDE_CODE_DISABLE_ADAPTIVE_THINKING=1` switches Claude Code from adaptive reasoning, where thinking is optional on each step, back to the earlier fixed thinking budget that `MAX_THINKING_TOKENS` controls. It works on Opus 4.6 and Sonnet 4.6:

```bash
export CLAUDE_CODE_DISABLE_ADAPTIVE_THINKING=1
```

The variable doesn't apply to Fable models, Sonnet 5 and later, Haiku 5.5, or Opus 4.7 and later. Those models always use adaptive reasoning, and the fixed budget mode doesn't apply to them either.